The unified HIPAA configuration on Claude Enterprise plans comes with a waiting period: after the Primary Owner applies it, wait one hour before turning on any cloud feature, such as unified Claude, Claude Code cloud sessions, or Remote Control. Applying it doesn't stop sessions and scheduled runs that started before, or just after, the moment it was applied. Those can keep their earlier network access.